An export loop that quits whenever a page comes back shorter than `limit` can lose the tail of a transcript. In the Claude Compliance API (Claude Enterprise organizations only), transcripts of local sessions, meaning Claude sessions on users' machines, arrive in pages that may be cut short by a response size limit. A request with the default `limit` of 100 might return 40 messages with more still waiting, and the same can happen at the maximum of 1,000. The correct loop condition is the `next_page` field: continue until its value is `null`.